`is-this-a-problem` is a skill in the Product Legal plugin, listed in the Claude marketplace, that gives a fast answer to the quick Slack question. It works by pattern-matching the question against the user's risk calibration, which the plugin learns in its cold-start interview. Phrases that trigger it include "is this a problem", "quick question" and "can we do X".